**Getting a Claude Sheet out through the Compliance API**

*Question:* Our team has a Claude Sheet with several tabs, and I'm scripting an export with the Compliance API. Will I get one file per tab, and is there anything special to put in the request?

*Answer:* You get one spreadsheet file. A Claude Sheet (`artifact_type` of `claude_sheets`) can be fetched from `GET /v1/compliance/apps/code/artifacts/{artifact_id}/content` only with `multi_file_format=zip`, and the response is a ZIP archive holding a single .xlsx file named `01-<id>.xlsx`, where `<id>` is an opaque identifier.

All of the Sheet's tabs are inside that file. Charts, conditional formatting and comments are among the things left out. The archive has no `files.json`, and omitting the parameter produces a `422` with `multi_file_unavailable`.